**`onboarding` and data-consolidate: who owns the export folder settings**

In the Claude for Manufacturing plugin, the `onboarding` skill owns three things about a plant's exports: the folder path, the file inventory, and the refresh cadence. The data-consolidate skill reads them from the `## Plant context` block rather than asking the user. Where no profile exists, data-consolidate asks for the path once, carries that answer through the run, and offers `onboarding` so that the next run does not ask again.